**The identity provider finishes sign-in from a different host**

An identity provider may begin sign-in at the host in its authorization URL and complete it from another one. When this happens with a managed MCP server, Claude Desktop can reject the second host and write its name to `main.log` as a rejected referrer host. Copy the hostname from the log and add it to the server's entry. The field that takes it is **Additional redirect referrer hosts**, which corresponds to the configuration key `oauth.additionalRedirectReferrerHosts`.